A loader at an energy utility writes one warehouse record per day by looping over time buckets from the Claude Enterprise `usage_report`, assuming they arrive oldest first with quiet days included. Its owner wants to know which parts survive a move to the Usage and Cost Analytics API (beta).

The outer loop must be rewritten. The legacy `usage_report` and `cost_report` return buckets; the new endpoints return flat rows ranked by `order_by`, only for combinations with data. Each row states its own `starting_at` and `ending_at`, keeps dimensions under `group`, and keeps metrics under `usage` or `cost`. In Python, a row grouped by model reads:

```python
for row in rows:
    print(f"{row.starting_at} {row.group.model}: {row.usage.total_tokens}")
```

The column mappings can stay, because the metric and amount fields, the user `actor` fields and `data_refreshed_at` all carry over.